**Repeating the editor definition on later requests**

A file-fixing conversation with the Claude API text editor tool spans several requests: one with the user's question, one returning the file contents, one confirming the edit. In Anthropic's Python example with `claude-opus-5-6`, none of these calls leaves the tool out. The request that returns the `view` output and the request that confirms the `str_replace` both hand `client.messages.create` the same definition that the first call used:

```python
tools=[{"type": "text_editor_20250728", "name": "str_replace_based_edit_tool"}]
```

Between those turns the `messages` list grows, while this `tools` argument stays identical.